**Troubleshooting: filtering Claude API user profiles by enforcement status**

The `enforcement_status[]` query parameter of `GET /v1/user_profiles` narrows an organization's user profiles to those whose `enforcement_status` is `unrestricted`, `pending`, `restricted` or `banned`. Three symptoms are specific to this filter.

**Symptom: the request is rejected with `invalid_request_error`.**
Check which beta header the request carries. The filter is refused under `user-profiles-2026-09-04` and under the beta headers that came before it.

**Symptom: `data` is empty or short, but matching profiles should exist.**
Look at `next_page`, the cursor returned beside `data`. Each request examines only a bounded number of profiles, so a filtered page can contain fewer profiles than `limit` allows, or zero, while more pages remain. Pass the `next_page` value as the `page` parameter of the next request and continue. The listing is finished only when `next_page` comes back `null`.

**Symptom: the request fails with `overloaded_error`.**
A filtered request returns this error when the enforcement actions of a profile cannot be read for the moment. The cause is a momentary read failure rather than the filter values, so send the same request again later.

A request that matches two statuses repeats the parameter once per value. This one asks for the first page, so it has no `page` parameter:

```bash
curl -G https://api.anthropic.com/v1/user_profiles \
    -d 'enforcement_status[]=restricted' \
    -d 'enforcement_status[]=banned' \
    -H 'anthropic-version: 2026-10-21' \
    -H "Authorization: Bearer $ANTHROPIC_API_KEY"
```